Letting Claude change workspace files without stopping for confirmation is possible in the Claude Code extension for VS Code through the permission mode named **Accept edits**; it applies to most files, not to all of them. For the opposite need, where nothing should change until you have read Claude's intentions and given approval, the permission mode to pick is **Plan**. There Claude lays out its intended steps first and holds off on changes.